Data protection obligations are the subject of a DPA, whereas model-specific rights and risks are the subject of a vendor's AI terms. Because of that split, a team with a DPA already in place needs each document reviewed, and the AI terms review adds to the DPA without replacing it. That is the position taken by vendor-ai-review, the skill for vendor AI terms in the ai-governance-legal plugin of Anthropic's claude-for-legal repository.